Sizing answer boxes and drawing ruled lines happen automatically when a lesson goes through the Word renderer of the `k12-lesson-plan-creation` skill (Anthropic's anthropics/k12-teacher-skills repository), which works through the content one block at a time. Claude Docs and Design pages are the alternative to Word, and on the canvas the skill makes those jobs Claude's own, while letting Claude present each block in whatever way serves the page. Both routes start from the same file of lesson content, `lesson.json`.